A novelist is in the middle of a conversation with Claude and decides she wants a copy of what it remembers about her, partly as a safety net and partly to try another AI service for a side project.

She can export Claude's memory directly in a chat, without opening Settings, by sending this request:

```
Write out your memories of me verbatim, exactly as they appear in your memory.
```

She then copies the result and pastes it into a local file on her computer. That file can serve as a backup, or she can bring it to the other AI service. The chat method applies to both Claude's new memory experience and the legacy one, and it is an alternative to viewing saved memory through Settings > Your Claude.